Which Ruby class fits a deployment on Claude Models on Google Cloud (Anthropic managed)? The main `anthropic` gem already includes it, though the application also needs the `googleauth` gem. A workspace ID goes in through `workspace_id:` or through the `ANTHROPIC_GOOGLE_CLOUD_WORKSPACE_ID` environment variable. The class is `Anthropic::GoogleCloudClient`, currently a beta client of the Anthropic Ruby SDK, and it is distinct from `Anthropic::VertexClient`, which covers the Google managed offering.

```ruby
gcp_client = Anthropic::GoogleCloudClient.new(workspace_id: "example-workspace-id")
```